While writing a handout for her publishing students, Lucía has already recorded the Adobe plugin's tools that begin with `asset_`. She now wants the remaining names so that her handout covers the rest of the list.

Adobe for Claude, Adobe's plugin in the Claude marketplace, shows nine other entries in the Tools list on its page:

- `acrobat_proxy`
- `acrobat_readonly_proxy`
- `adobe_mandatory_init`
- `animate_design`
- `boards_add_items_to_board`
- `boards_create_new_board`
- `change_background_color`
- `convert_pdf_to_indd`
- `create_firefly_board`

Two of these names start with `acrobat_` and two start with `boards_`, while the other five share no prefix. Lucía adds all nine to her handout beneath the asset tools. Acrobat and Firefly, whose names appear inside some of these identifiers, are among the Adobe products whose capabilities the plugin brings into a Claude conversation.